**Q:** I'm building a web app on the Zoom Video SDK, and my plan was to show participants' video with `renderVideo()`. That's still the standard call, isn't it?

**A:** No. `renderVideo()` is deprecated, and `attachVideo()` is the call to use. This is the first key point of the video-rendering guide for the Zoom Video SDK for Web, which belongs to the video-sdk skill of the partner-built Zoom plugin for Claude in Anthropic's knowledge-work-plugins GitHub repository. The guide states it as a critical rule: "NEVER use `renderVideo()` - it's deprecated. Always use `attachVideo()`." The method takes a user ID and a quality level and resolves to an element that you add to the page:

```javascript
const videoElement = await stream.attachVideo(
  currentUser.userId,
  VideoQuality.Video_360P
);
document.getElementById('my-video-container').appendChild(videoElement);
```